**Claude Ship and its three parts**

Claude Ship is Anthropic's product for moving a pull request, meaning a proposed change to a code repository, through review, fix and approve until it is ready to merge. Anthropic announced it in beta on November 23, 2026, for GitHub repositories on Team and Enterprise plans.

The product has three components, and they were at different stages of release on launch day. Code Review was already generally available. PR Steward and Claude Approvals were new agents, both in public beta.

PR Steward takes on the problems that hold a pull request up. It works on failing checks, merge conflicts and review feedback. Anthropic says it is designed not to approve or merge pull requests.

Claude Approvals handles approval. A team writes an approval policy as a file in the repository, and the agent applies it. According to Anthropic, Claude Approvals is designed to approve only the changes that the policy allows.

What merges is determined by the organization's settings and its GitHub branch rules. Anthropic notes one consequence directly: if the team's approval policy and its rules allow it, a change can merge without a person having reviewed it. A team that wants human review of certain changes therefore depends on what its policy and branch rules permit.